Admins moving an organization from Claude Enterprise to Claude Desktop on a third-party provider (Claude Desktop on 3P) may not want users hunting for the import setting. The app can instead prompt people to import at the moment they begin a new chat or task. This optional feature is the import prompt, and it starts out as `off`. Its other two values are `detect` and `show`, and the key that holds the value is `bannerBehavior` under `claudeAiImport`.